Open interest, funding and netflow are the three measures by which a Claude user can sift through Hyperliquid perps, meaning perpetual futures. For tokens, a different set of filters applies: market, flow, sector, age and trader. Both searches fall under "Screen for opportunities," a capability on the marketplace listing of the Nansen plugin for Claude.